Running a linter in Claude Code only after file writes and edits takes a `PostToolUse` hook whose matcher is `"Edit|Write"`. This works because the matcher on tool events is checked against the name of the tool, so `Bash` or the pattern `mcp__.*` can be used the same way. The same rule covers `PreToolUse`, `PostToolUseFailure`, `PermissionRequest`, and `PermissionDenied`. The input field being compared is `tool_name`, shown here in an abbreviated hook input:

```json
{ "tool_name": "Bash", "tool_input": { "command": "rm -rf /tmp/build" }, ... }
```